**Taking the merchant MCP server to production (anthropics/commerce-agents)**

A team preparing the Managed Agents merchant agent from anthropics/commerce-agents for production has two questions about the MCP server it hosts in front of its back-office systems. The first is what a production deployment changes, and the answer is in the identity section of the README for `merchant-mcp-server`. The second is what the server enforces, which is written up separately in the file `docs/safety.md`.